Some companies can jump to Finish setup, step 5 of the application process for the beta Enterprise Frontier Safeguards program, because they are eligible already. On Claude Platform, Claude Platform on AWS, and Claude Models on Google Cloud (Anthropic managed), the sign of this is an **Enterprise Frontier Safeguards** entry on the Claude Console's Programs page (https://platform.claude.com/settings/programs).